**Q: My understanding is that Claude Code is strictly a terminal thing. A coworker said she uses it "in the cloud." Is she confusing it with some other product?**

She's describing a real option. Claude Code can be used in the cloud as well as in the terminal. The terminal is how the product is usually introduced, since its Help Center description is "Use Claude in your terminal to write, review, and ship code," and that probably explains your impression. Cloud use is a second way to work with Claude Code, and the Claude Help Center gives it a dedicated article called "Use Claude Code in the cloud."